There is no need to remove `cache_control` blocks from a request before measuring its size, since they are allowed there. They won't cause any caching, however, because prompt caching (the caching of prompt prefixes) takes place only during real message creation. The number you get back is an estimate computed apart from caching logic. That is how Claude's token counting endpoint, `client.messages.count_tokens` in Python, treats such requests.